`type` appears twice in a Claude Messages API content block that references a Files API file, and the two fields do different jobs. The outer `type` names the kind of block: `"image"` for a picture, `"document"` for a PDF or text document. The inner `type`, inside `source`, is `"file"` and is paired with `file_id`. In Python, with `image_file` and `uploaded` as results of `client.files.upload`:

```python
picture = {"type": "image", "source": {"type": "file", "file_id": image_file.id}}
report = {"type": "document", "source": {"type": "file", "file_id": uploaded.id}}
```

Only the outer value and the ID differ between these two blocks.